**Q: Which pieces of a conversation can a Claude Code mod target when it styles messages in the Desktop app?**

The `style` object that the mod passes to `$.theme.set` has five keys, each naming a part of the conversation in the Code tab:

* `Text`: the words of your messages and Claude's replies, wherever `UserMessage` or `AssistantMessage` doesn't set the same property
* `Heading`: headings in Claude's replies, which otherwise use the reply's font
* `UserMessage`: your messages
* `AssistantMessage`: each block of text in Claude's replies
* `ToolUse`: a tool call's row

So a `color` on `UserMessage` applies to your messages in place of a `color` on `Text`. Styles require Claude Code v2.1.329 or later in the Code tab and don't appear in the terminal, VS Code extension, or mobile app.